During a two-week holiday shutdown, a company might want its cron-scheduled agent in Claude Managed Agents (beta) to rest and then carry on as before. On resumption, the deployment waits for the next occurrence on its schedule, and the firings suppressed over those two weeks are never backfilled. The break begins with `POST /v1/deployments/{deployment_id}/pause` and ends with `POST /v1/deployments/{deployment_id}/unpause`. In operation names, these are PauseDeployment and UnpauseDeployment.